**Q: Claude Messages API on Microsoft Foundry: supported? All models or a subset?**

It is supported, and for all models. Microsoft Foundry is one of the seven platforms where the Messages API, Anthropic's interface for prompting Claude directly, is available. Its status there is "Available" for all Claude models rather than for a subset, and it is marked stable.

Foundry shares that status with the other six platforms: the Claude API, Amazon Bedrock, Amazon Bedrock (bedrock-runtime), Claude Platform on AWS, and the Anthropic managed and Google managed variants of Claude Models on Google Cloud.